**`checkHDCapability`: the complete HD detection flow**

`checkHDCapability` is the example function that the Zoom plugin's Video SDK Web reference (anthropics/knowledge-work-plugins) gives for detecting HD capability in the Zoom Video SDK for Web. It works in four steps: test for SharedArrayBuffer, check system requirements, check feature requirements, and, after joining, query the media stream. Video compatibility comes from the `.video` property of the system requirements result.

```javascript
async function checkHDCapability(client) {
  const sabAvailable = typeof SharedArrayBuffer === 'function';
  const compatibility = ZoomVideo.checkSystemRequirements();
  const features = ZoomVideo.checkFeatureRequirements();
  const stream = client.getMediaStream();

  return {
    sharedArrayBuffer: sabAvailable,
    videoCompatible: compatibility.video,
    hdSupported: stream.isSupportHDVideo(),
    maxQuality: stream.getVideoMaxQuality(),
    maxRenderable: stream.getMaxRenderableVideos(),
    multipleVideos: stream.isSupportMultipleVideos(),
    virtualBackground: stream.isSupportVirtualBackground()
  };
}
```